**How to install an agent identity key in a Docker Compose stack (self-hosted Claude Managed Agents)**

Agent identity lets a self-hosted Claude Managed Agents server sign tokens that name each agent for the MCP servers or gateways (receivers) that it calls. These steps create the key and hand it to a Docker Compose deployment.

1. At the top of the extracted archive, generate a 2048-bit RSA key:

```bash
mkdir -m 700 agent-identity
openssl genpkey -algorithm RSA -pkeyopt rsa_keygen_bits:2048 -out agent-identity/signing-key.pem
```

2. Export the public keys, using your own issuer URL, the address where receivers fetch them:

```bash
CMA_AGENT_IDENTITY__ISSUER=https://agents.example.com \
CMA_AGENT_IDENTITY__KEY_FILE=./agent-identity/signing-key.pem \
  ./cma-server export-issuer -out issuer-files
```

The files land in `issuer-files/.well-known/`. Host `issuer-files` at the root of the issuer's hostname as `application/json`. Running steps 1 and 2 again can overwrite your key and publish a different one, after which receivers refuse your servers' tokens.

3. When the archive includes a `compose` directory, run `mv agent-identity compose/agent-identity`.

4. Open `docker-compose.yml`. In the `cma-server` service, remove the line `volumes: *server_mounts` and uncomment the `volumes:` block under it. The service stops reading the `x-server-mounts` list, so repeat in that block any edits that you made to the list.

5. From the directory that contains `agent-identity`, run `sudo chown -R root:root agent-identity`. Skip this on Docker Desktop on macOS or rootless Docker.

6. Add the `agent_identity` section to the settings file and list the receiver's hostname in `mcp.allowed_hostnames`.

7. Run `docker compose up -d` from the Compose file's directory instead of a restart. A later change to the settings or key files alone follows the regular procedure for applying a settings file change.